**Picking out the third paragraph of a four-block result**

A recipe sent to the Claude Messages API as a `search_result` has four text blocks: ingredients, preparation, baking and storage. A citation of the baking step alone reports the pair 2 and 3, because positions begin at 0 and the second number points just past the last cited block. Slicing `content[2:3]` in Python gives the block whose text fills `cited_text`. The two numbers are the `start_block_index` and `end_block_index` fields.

```json
{
  "type": "search_result_location",
  "cited_text": "Bake for 25 minutes.",
  "source": "kb://recipe-scones",
  "title": "Scones",
  "search_result_index": 0,
  "start_block_index": 2,
  "end_block_index": 3
}
```